**My guess was that a Ruby tool's parameters are just keyword arguments on the tool's method. How do I actually give Claude their types and descriptions?**

Parameters are declared in a separate typed class. For the tool runner in Anthropic's Ruby SDK, a beta feature, you subclass `Anthropic::BaseModel` and write one line per field: `required` or `optional`, then the field name, its type, and a `doc:` description. To limit a field to fixed values, use `Anthropic::InputSchema::EnumOf[...]` as the type.

```ruby
class GetWeatherInput < Anthropic::BaseModel
  required :location, String, doc: "The city and state, e.g. San Francisco, CA"
  optional :unit, Anthropic::InputSchema::EnumOf["celsius", "fahrenheit"],
           doc: "Temperature unit"
end
```

This declares `location` as a mandatory string and `unit` as an optional choice between `celsius` and `fahrenheit`. Your `Anthropic::BaseTool` subclass attaches it with `input_schema GetWeatherInput`.